A CA fingerprint identifies the certificate authority (CA) that one install of a Claude Enterprise MCP tunnel uses. It consists of 64 hexadecimal characters. Print it for the install, open the tunnel's page, and compare the value with the CAs shown under **Certificates**; the match is the CA belonging to that install. Printing it yourself applies to release 3.0.0 or later. If the install runs an earlier release, request the fingerprint from your Anthropic account team, and leave all certificates unrevoked in the meantime.